A communications manager, Lucia, wants Claude Tag to look up recent news coverage of her industry from a Slack channel. She files an IT ticket asking which search engine host needs to be allowed and whether someone must set up an account for it.

The ticket can be closed with no change. Web search in Claude Tag needs no domain entry, no connector, and no environment setting. It is Anthropic's built-in web search tool, and the searching happens on Anthropic's servers rather than in the channel's sandbox, so no allow layer applies. Blocked domains don't govern web search either.

Lucia can ask her question in the channel, and Claude reads and cites content from the pages the search matches. Opening a URL from the sandbox is a separate network request, and that host does have to be allowed.